**MCP connector, toolset deferred vs loaded: any measured cost difference, and a catch?**

Anthropic measured it on August 19, 2026, on Claude Sonnet 5, attaching a public GitHub MCP server through the MCP connector to a 20-issue triage job. Three runs with the server's toolset deferred cost $0.56 per run against $0.70 for three runs with it loaded, a 20% saving. Both arms answered 17, 16 and 16 of the 20 issues correctly.

The catch is that behavior differed. These requests included no tool search tool, and with the toolset deferred no run called any of the server's tools. With the toolset loaded, each run called the server's `issue_read` tool 3 or 4 times. The cheaper arm did the job without using the GitHub server's tools.